"List the CAs in use" is the first step in auditing the certificate authorities (CAs) of a Claude Enterprise MCP tunnel. It calls for printing the CA fingerprint of every install of the tunnel. Installs that are stopped count, and so do installs that share a cluster or host. A host that was added to an install uses the CA of that install's first host.